**Q: How would I hear about new or updated community legal skills in Legal Builder Hub? Do I have to go looking each time?**

Manual searching isn't required, because `registry-sync` in the Legal Builder Hub plugin handles this. It runs a periodic check of your watched registries, the registries of community skills that the plugin follows, looking for both new skills and updated ones. It posts notifications according to your update preferences. The check can run on a schedule, or you can trigger it yourself by saying "sync registries" or "anything new". Legal Builder Hub is listed in the Claude marketplace, where `registry-sync` appears among the included components.